**Schema notes: storing effective spend limits in a warehouse table**

A table of Claude Enterprise members' limits can be loaded from `GET /v1/organizations/spend_limits/effective` in the Spend Limits API. The call needs an Enterprise Admin API key with the `read:spend_limits` scope and is unavailable to Claude Platform (Claude Console) organizations. Its `data` array has one row for every current member, and `next_page` sits beside it at the top level.

| Field | Example content |
| --- | --- |
| `scope` | `{"type": "user", "user_id": "user_01AbCdEfGh"}` |
| `actor` | type `user_actor`, with `user_id`, `name`, `email_address`, `deleted` |
| `amount` | `"50000"` (cents for USD) |
| `currency` | `"USD"` |
| `period` | `"monthly"` |
| `source` | `{"type": "seat_tier", "seat_tier": "enterprise_standard"}` |
| `spend_limit_id` | `"spl_01XyZaBcDeFgHiJkLmNoPq"` |
| `period_to_date_spend` | `"31402.5"` |

**Let `amount` be null.** In these effective rows, `null` marks a member with no spend limit at all. The string `"0"` is a different state, in which the member cannot go beyond the plan's included usage. Collapsing the two corrupts the table.

**Keep configured rows separate.** Following `spend_limit_id` to `GET /v1/organizations/spend_limits/{id}` returns a configured limit, where a `null` `amount` says only that no numeric limit was set. It cannot separate unlimited from included-usage-only, so that distinction must come from the effective row.

**Store `period` as free text.** It is the repeating window for enforcement and for resetting spend. Only `monthly` is supported, with a reset at 00:00 UTC on each calendar month's first day, but the set of values is open and a strict enum could reject an unknown one. Keep `period` next to `scope`, because a spend limit is identified by the pair `(scope, period)`.